**Where the Google token goes when a URL override is forgotten**

A URL override exported weeks ago and never removed keeps having an effect: the `ant` CLI sends its requests for Claude Models on Google Cloud (Anthropic managed) to that address, and the Google token goes with them. A stale override should therefore be unset. `ANTHROPIC_BASE_URL` and `--base-url` aren't the settings to look for, since `ant` doesn't use them on this platform. The ones that redirect it are `--google-cloud-base-url` and `ANTHROPIC_GOOGLE_CLOUD_BASE_URL`.